**Q: To be safe, I assume I should fill in every optional field on a TRES Finance rollup rule, using null where I have nothing to say?**

That is the opposite of the guidance. The tres-rollup-rules skill in the TRES Finance plugin for Claude Code says the optional fields of a RollupRule, the object that selects which sub-transactions get aggregated, have safe defaults and should be set only when needed. Unused ones are omitted rather than sent as `null`.

The optional fields are `senderIdentifier`, `recipientIdentifier`, `originalSenderPrefix`, `originalRecipientPrefix`, `methodIds` (a list), `maxAmount`, `minAmount`, `excludeFiat` (default false), `excludeInternal` (default false), `subtxType` (a value of the FinancialAction enum, such as `REWARD`), `bufferInDays`, `cutoffTime` (format "HH:MM") and `rollupInternalTransfersOnly`.